**Skills for consistent design standards**

A Skill can package visual references, successful examples and specific design preferences for Claude. With it, Claude applies the user's established design standards without the user re-explaining those preferences every time. A user can ask Claude to help create a content design skill, which bundles formatting preferences, aesthetic direction and quality standards into a reusable workflow.